An analyst wants a small logo next to every company on her funding recap, including the obscure startups, and asks how the slide avoids blank spots.

Step 6 of the funding-digest skill in S&P Global's plugin generates a logo for each company featured in the key takeaways or notable deals, using a two-tier local pipeline. The `fetchLogo` function tries the `simple-icons` npm package first and otherwise draws an initial-based logo with `sharp`:

```javascript
async function fetchLogo(companyName, outputDir) {
    const fileName = companyName.toLowerCase().replace(/[\s.]+/g, '-') + '.png';
    const outPath = path.join(outputDir, fileName);

    // Tier 1: Try simple-icons
    const icon = findSimpleIcon(companyName);
    if (icon) {
        await simpleIconToPng(icon, outPath);
        return { path: outPath, source: 'simple-icons' };
    }

    // Tier 2: Generate initial-based fallback
    await generateInitialLogo(companyName, outPath);
    return { path: outPath, source: 'initial-fallback' };
}
```

Here `findSimpleIcon` looks up a brand icon by name, `simpleIconToPng` converts it to a PNG, and `generateInitialLogo` draws the fallback. The returned `source` value, `'simple-icons'` or `'initial-fallback'`, records which tier made the file.